**The `command` field of the Claude text editor tool**

The text editor tool, named `str_replace_based_edit_tool` in the Claude Messages API, is an Anthropic-defined tool for viewing and modifying text files. It supports four commands: `view`, `str_replace`, `create`, and `insert`. Claude picks one by setting `command` inside the `input` object of a `tool_use` block, the content block in which Claude requests a tool call. All four commands also carry a `path`, which names the target of the operation.

```json
{
  "type": "tool_use",
  "id": "toolu_01A09q90qw90lq917835lq9",
  "name": "str_replace_based_edit_tool",
  "input": {
    "command": "view",
    "path": "primes.py"
  }
}
```